**Two engineers, two TTFT numbers: a conversation about a Claude API service**

Priya and Tomás timed the same Claude API requests, on which the model thinks before answering, and their figures for "TTFT" were many seconds apart.

**Tomás:** My timer stops when the first word of the answer shows up.

**Priya:** Mine stops at the first token of any kind, and here that token is thinking.

**Tomás:** So one of us has a bug.

**Priya:** Neither does. The abbreviation has two meanings in circulation. Anthropic's latency optimization guide uses time to first token for the start of the response, thinking included. Plenty of people use the same letters for the first output after thinking, which the guide names time to first visible output. That is your number.

**Tomás:** Why is the gap so wide?

**Priya:** Visible output means the first text or the beginning of a tool call, something a user or the app can act on. If the model thinks first, it can't arrive until the thinking ends, and the display setting doesn't change that.

**Tomás:** What goes into yours?

**Priya:** Two parts: a floor that depends on which model we call, and the time spent reading any portion of the prompt that isn't cached.

**Tomás:** Which do we report?

**Priya:** We judge latency per completed task, on the wait our users really feel. These are two of four measures that locate where the wait comes from; time to finish and output speed are the others. We keep both of ours and rename them.

**Tomás:** And the mobile team's dashboard that just says "TTFT"?

**Priya:** We open their code or logs and check which event stops the clock.